Firing every `POST /autofills` call in parallel as soon as the calendar is built can leave half the Canva designs with empty image placeholders, because the product photos weren't uploaded first. To prevent this, three steps sit between the calendar and generation: a slot-by-slot inventory of each autofill field, the upload of missing product images, and the owner's confirmation of all field values. Parallel generation follows, with each field already populated. This sequence is prescribed to Claude by social-content-engine, a skill in Anthropic's small-business plugin.